A product owner for a library's catalog app receives incident notes as chat fragments and log screenshots, then rewrites them into something her team can plan from. She worries an automated agent will add yet another format.

In the monitoring loop of Claude Academy's AI-native SDLC playbook, Claude writes its diagnosis as intent.md, in the same Stage 1: Plan format a person would use. The document covers the anomaly and its evidence, a proposed outcome, the affected systems and any open questions. The playbook's example begins:

```markdown
# Intent: status endpoint 5xx after release 4f2c9e1
Author: monitoring agent (status_5xx_rate, 3 sigma). Status: draft.
## Problem
The 5xx rate on GET /claims/{id}/status read 1.9% at 14:00. The 30-day mean is 0.2%.
```

From there the finding goes through the pipeline like any other work, and product-facing findings are routed to her at triage.